**Q: So the single-agent-loop skill's whole aim is to get rid of every subagent until only one agent is left?**

No. The single-agent-loop skill, from Anthropic's anthropics/single-agent-loop-kit repository, moves a multi-agent system toward one agent loop, but it removes a subagent only when the numbers say the replacement holds. Every change is measured against the same eval before and after, and that comparison is the evidence for removal. The skill says directly that "Keeping a subagent is a fine outcome." Its stated goal is "a system you have evidence for, not the smallest possible number of agents," so a migration that ends with some subagents still in place is consistent with what the skill sets out to do.